A home-brewing assistant contains a retry wrapper that its author wrote in Python. Whenever Claude Fable 5.2 declines a question, the wrapper copies the request, swaps the model name and makes a second call.

The Claude API can perform that rescue itself. With the server-side `fallbacks` parameter (beta, `server-side-fallback-2026-07-01`), a policy decline makes the API run the same request again on the named fallback model, such as `claude-opus-4-8`, inside the same call. The application sends one request and needs no second one. Code for `claude-fable-5-2` should include the parameter by default, because a refused request just stops without it.

A final `stop_reason` of `"refusal"` means the whole chain refused. The parameter is rejected by the Batches API, unavailable on Amazon Bedrock, Vertex AI and Microsoft Foundry, and not listed for Claude Platform on AWS; those platforms call for the client-side `BetaRefusalFallbackMiddleware` instead.